**I've heard that if a major SDK is late, the MCP spec release slips and the SDK gets demoted. Is that how it works?**

Neither follows automatically. SEP-3398, the Model Context Protocol (MCP) process proposal accepted on 2026-10-14, says that an individual SDK's delay does not postpone publication of the specification and does not automatically change that SDK's tier. Tier decisions remain under the existing SDK tiering policy. The consequences of a delay are escalation and disclosure: when an SDK misses its beta or stable milestone, the miss is escalated to the Core Maintainers and the SDK Working Group, and it is disclosed in the release guidance.